The `basic` credential type lets a Claude Tag Bundle authenticate Claude's requests with HTTP Basic authentication. It requires `username` and `password`, though `password` may be an empty string. Certain services take their API key in `username`, so an `auth` object can look like this:

```json
{"type": "basic", "username": "YOUR_API_KEY", "password": ""}
```

The type is available through the Claude Tag API, in beta for Claude Enterprise organizations only.